Olga deploys a TypeScript invoice-sorting agent under a restricted service account. It starts normally under her own login, yet under the service account it stops with `Claude Code native binary not found at <path>`, even though she can see the file sitting there.

The TypeScript Claude Agent SDK uses this wording for two situations: the file at the resolved path is missing, or the running process can't access it. A second message, `Claude Code executable not found at <path>. Is options.pathToClaudeCodeExecutable set?`, has the same meaning. The `pathToClaudeCodeExecutable` option is where a custom location for the Claude Code CLI is set.

Olga needs to verify both conditions. She confirms that a file exists at the exact path printed in the message, and then that the process, running as the service account, is able to access it.